A music academy's app has two kinds of users: teachers who open a lesson and pupils who come into it. Amara, the product manager, is writing the ticket for the video feature and needs to know whether both groups use the same call.

They do not. In the lifecycle that the partner-built Zoom plugin for Claude recommends for the Zoom Meeting SDK in React Native, the user's choice leads to one of two calls. A participant enters with `joinMeeting`. A host uses `startMeeting`, and that call comes with a ZAK, which the plugin lists for the host path. Either way, the native Meeting SDK UI and session run next.

Amara splits the ticket: pupils get `joinMeeting`, and teachers get `startMeeting` with a ZAK. The plugin is in the anthropics/knowledge-work-plugins GitHub repository.